Menu translations at a food-truck ordering kiosk run on Claude Opus 5 with reasoning switched off. Hoping for better wording, the developer turns the work level up to its highest setting, and the Claude API answers with a 400.

Claude Opus 5 accepts `thinking: {type: "disabled"}` only when `effort` is `high` or below. At `xhigh` or `max` the combination is rejected. Claude Haiku 5.5 follows the same rule. To keep thinking off, the request caps effort at `high`:

```json
{
  "thinking": {"type": "disabled"},
  "output_config": {"effort": "high"}
}
```

Deleting the `thinking` parameter does not produce a no-thinking request at `max`. Thinking is on by default on Claude Opus 5, so a request without the parameter runs adaptive thinking. The developer therefore chooses between thinking off at `high` or lower, and `xhigh` or `max` with thinking on.